During a code review, Lena pauses at the object a colleague passes when joining an embedded Zoom meeting that has a password. She wants to be certain the key is capitalized correctly. In Zoom Meeting SDK Web Component View the answer is `password`, written entirely in lowercase. The Component View skill in the Zoom plugin for Claude stresses this, listing the parameter as lowercase in its overview and flagging it again with a comment in its sample join call:

```javascript
await client.join({
  signature: signature,
  sdkKey: sdkKey,
  meetingNumber: meetingNumber,
  userName: userName,
  password: password,  // lowercase!
  userEmail: userEmail,
});
```

Here `client` is the instance from `ZoomMtgEmbedded.createClient()`. The field is a string and is required when the meeting has a password set.